**Defining the assistant and the place it runs**

A freelance developer named Luca has a system prompt ready for a retail client's personal shopper. He now needs the Python calls that turn it into something a session can use.

Claude Managed Agents, in public beta, needs two objects per session: an environment (the container that the agent runs in) and an agent (the model, system prompt and tools). The Anthropic Python SDK creates them like this:

```python
from anthropic import Anthropic

client = Anthropic()
environment = client.beta.environments.create(
    name="shopping-demo",
    config={"type": "cloud", "networking": {"type": "limited"}},
)
agent = client.beta.agents.create(
    name="Personal Shopper",
    model="claude-sonnet-4-6",
    system="You are a personal shopping assistant for a retail brand.",
    tools=[
        {
            "type": "agent_toolset_20260401",
            "default_config": {
                "enabled": True,
                "permission_policy": {"type": "always_allow"},
            },
        }
    ],
)
print(agent.id)  # agent_01...
```

The environment's `config` selects a cloud container with limited networking. The agent's `id` starts with `agent_`, and its `tools` entry is the built-in agent toolset. Luca can reuse both objects across many customers and sessions.